Claude Desktop on third-party (3P) now supports file exchange with some managed Model Context Protocol (MCP) servers. Users can send files to the HTTP servers among their managed MCP servers, and they can save the files those servers return. The capability is described for the HTTP servers specifically, within the set of managed MCP servers.